**Q: Writing a stream fixture for anthropic-sdk-typescript. If the server doesn't send a key, I set it to `null`, yes? Any other test conventions?**

No, leave the key out. The repository's `CLAUDE.md` contributor guide says that in a stream fixture, a key the server omits is left out rather than set to `null`. More generally, fixtures are built from what the server sends, and the keys and IDs in them are kept obviously fake.

Two other conventions from the guide affect how tests are written. Cases that differ only in their input share one parameterized test. A test that changes an environment variable or other process state puts it back.